**Can Claude Code help me work on a Claude Approvals policy?**

*I inherited a Claude Approvals policy file from someone who left the team, and I need to understand it before I touch it. Is there a command for that?*

There's a bundled skill in Claude Code called `/claude-approvals`. It can edit, explain, or tune a Claude Approvals policy file or classifier. After the command, describe what you want changed or explained:

```
/claude-approvals explain what this policy file does
```

Two requirements must both be met. You need Claude Code v2.1.331 or later, and you need feature-flag fetching. If the skill isn't working for you, check those two first.